Preparing benefits cases for staff review, processing documents and modernizing IT are tasks that Anthropic names for agents in the public sector. Its claim is that public sector teams in particular will find Claude Managed Agents for Amazon Bedrock effective for such work, all under AWS security controls they already have in place. Anthropic also says that the service, announced in public preview, is able to serve any industry.